For Claude to work from the repository that a team's on-call channel reads, several files have to be copied there. The safety rules go in first, as one block merged word for word into the existing `CLAUDE.md`. Alongside them go `templates/`, `eval/replay.md`, `ONBOARD.md`, the `skills/` folder (oncall-setup, triage and handoff, with weather optional) and `README.md`, needed because oncall-setup looks it up by name. The demo and regression test in `test-fixtures/` can be skipped, and `hooks/` matters only for plugin installs. That is the copy step of Anthropic's On-Call Kit.